**Q: How many legal plugins did Anthropic put out for Claude, and what are they called?**

Anthropic released 12 practice-area plugins in its "Claude for the legal industry" launch. A practice-area plugin packages the tasks that lawyers run most often, and each of the 12 is built around a specific legal role. They are Commercial Legal, Corporate Legal, Employment Legal, Privacy Legal, Product Legal, Regulatory Legal, AI Governance Legal, IP Legal, Litigation Legal, Law Student, Legal Clinic and Legal Builder Hub. All of them can be downloaded from the Legal Marketplace. Anthropic's stated reason for organizing them by role was that legal work looks different depending on the seat a person is in.